The Claude GitHub App, found at github.com/apps/claude, is how Claude Security gets access to repositories on GitHub.com and GitHub Enterprise Server. An owner installs the app and then grants it access to the repositories that should be scanned. Claude Security is the beta capability for Enterprise plans that watches codebases for security vulnerabilities and tracks each finding until it is fixed.